**Whose prices does a session budget use on a self-hosted Claude Managed Agents server? I want to cap spending for an agent that runs under our own model ID.**

The budget is measured against the prices configured on your server. By default, those are Anthropic's list prices as of the release you installed, so they reflect that release's price list.

Two cases require you to set your own prices. The first is yours: using a session budget with your own model ID. The second is counting running time toward the budget. Configure prices on the server for either case. When you choose the budget itself, remember that a Managed Agents budget amount is expressed in cents, so "500" means $5.